For a quarterly review, an engineer at an insurance-quote comparison site must count every bulk Claude job the team has in its Workspace. Seeing `limit=20` in a snippet, she assumes it stops at twenty jobs and starts sketching code to request page after page herself.

That code is unnecessary. The list endpoint of the Message Batches API does return paginated results, but Anthropic's Python SDK fetches additional pages as the loop needs them. An ordinary `for` statement therefore keeps going through the Workspace's Message Batches:

```python
import anthropic

client = anthropic.Anthropic()

total = 0
for message_batch in client.messages.batches.list(limit=20):
    total += 1
print(total)
```

No page bookkeeping appears in her script, since the SDK makes the follow-up requests. The count covers the Message Batches in that Workspace.